# Forum answer: "My batch says succeeded, so why is the JSON broken?"

> We extract product data with Claude structured outputs in an overnight batch, on a model later than Claude 5.5. A few results have the type `succeeded` but contain half a JSON object or nothing. Is this a bug?

One likely cause is `schema_enforcement_failed`, a stop reason that models later than Claude 5.5 can return in the rare case that a response doesn't match your schema. Batch results give such a response the result type `succeeded`. That type alone therefore can't tell you the output conforms. Read the stop reason of each result and parse the JSON only when it is `end_turn`.

The batch behavior fits the ordinary Claude API behavior, where this stop reason isn't an error. A direct request returns status 200 and is billed. Its `content` can be empty, and the JSON can be truncated or missing altogether.

If you run the same extraction by other routes, the signal looks different:

- **OpenAI SDK compatibility.** You see `finish_reason` set to `length`. A response that hits the token limit reports that same value, so `length` doesn't separate the two causes.
- **Amazon Bedrock.** The failure is an error. A non-streaming request returns a 400, and for JSON outputs the message says "the response could not be completed to match the schema." A stream ends with an error, which might not state the reason.
- **Message threads.** The failed response can stay in the thread, so start a new thread without it.

For the affected batch items, discard the output and send those requests again from your own code.